**Memory tool reference implementations and access control**

The reference implementations of the Claude API memory tool, the client-side tool that keeps files for Claude between sessions, have no built-in access control. A system that serves several users has to add two things itself: a separate memory directory for each user, and authentication. Both are implemented in the tool handlers, the developer's code that carries out memory commands.